**Q: I'm new to Anthropic's cost reporting. How do I tell whether we're paying for tokens, web search or something else, and how much goes to caching?**

Two dimensions on the beta Get Cost By Dimension endpoint (`GET /v1/organizations/analytics/cost`) answer that. `group.cost_type` names the cost component: `code_execution`, `session_usage`, `tokens` or `web_search`. It is null when a row carries the combined total.

`group.token_type` subdivides token cost, so it has a value only when `cost_type` is `tokens` and is null otherwise. Its values are:

- `cache_creation.ephemeral_1h_input_tokens`
- `cache_creation.ephemeral_5m_input_tokens`
- `cache_read_input_tokens`
- `output_tokens`
- `uncached_input_tokens`

When `group_by` includes either dimension, `cost.requests` is null, because request counts have no per-component attribution. Read the count from an ungrouped response instead.